"I'm busy all day and couldn't tell you with what," says Ingrid, a freelance interior decorator who wants AI to take something off her plate.

The task audit in Claude Academy's AI Fluency for Small Businesses course is built for that starting point. It is Part I of the "Mapping automation opportunities" exercise, and it asks the learner to think about the past week of work and list 5–10 tasks that felt repetitive or time-consuming. The course's examples are responding to customer inquiries, updating social media, generating invoices, following up with leads and compiling reports. Ingrid can look back over her last week and write down between five and ten such chores. That list is what she later sorts by how appropriate each task is for AI.